A freelance bookkeeper is building his first Claude plugin and has an empty folder open, unsure where each file belongs. The create-cowork-plugin skill, part of the cowork-plugin-management plugin in Anthropic's knowledge-work-plugins repository, includes three example plugins in `references/example-plugins.md`. All three share one base layout. The manifest sits at `.claude-plugin/plugin.json`. Each skill has its own folder, following the pattern `skills/<skill-name>/SKILL.md`. A `README.md` sits at the plugin root.

The smallest example, `meeting-notes`, contains nothing beyond that base:

```
meeting-notes/
├── .claude-plugin/
│   └── plugin.json
├── skills/
│   └── meeting-notes/
│       └── SKILL.md
└── README.md
```

The larger examples, `code-quality` and `engineering-workflow`, keep these same three elements and add files around them, such as `.mcp.json` at the root. The bookkeeper can create the base first and give every further skill its own folder under `skills/`.